A paralegal mostly needs Claude to pull text out of PDFs, though now and then she has a form to fill in. She doesn't want the long form instructions in the way of the everyday job.

Anthropic's skill-creator skill, in the financial-services GitHub repository, offers a pattern called "High-level guide with references." It is the first of its progressive disclosure patterns, which load a skill's content in stages to save context. The skill's main file, SKILL.md, carries a quick start and links out for advanced features:

```markdown
# PDF Processing

## Quick start

Extract text with pdfplumber:
[code example]

## Advanced features

- **Form filling**: See [FORMS.md](FORMS.md) for complete guide
- **API reference**: See [REFERENCE.md](REFERENCE.md) for all methods
- **Examples**: See [EXAMPLES.md](EXAMPLES.md) for common patterns
```

Per the guide, Claude loads FORMS.md, REFERENCE.md or EXAMPLES.md only when needed, so routine text extraction relies on the quick start alone.